Related tickets and how they were resolved, known issues or workarounds, and SLA status with response time commitments come from the tool marked `~~support platform`. Account details and plan level, contacts and key stakeholders, and earlier escalations or sensitive issues come from the tool marked `~~CRM`. Both lookups are conditional on the tool being connected. They form part of the research that Claude does before writing a customer reply under the /draft-response skill in Anthropic's customer-support plugin.